The `/ai-inventory` skill in the ai-governance-legal plugin (GitHub repository anthropics/claude-for-legal) includes a classification walk-through whose Step 2 assigns an AI system's risk tier under the EU AI Act. The step asks, "What does the system do, and does the use case fall into a regulated category?" It then checks five categories in a fixed order: A, Article 5 prohibited practices; B, Annex III high-risk areas; C, GPAI (general-purpose AI); D, limited risk; and E, minimal risk, which covers everything else.